# Troubleshooting: backgrounding and forking in Claude Code

These entries cover background sessions and agent view, the research-preview screen opened with `claude agents`.

**`/bg` ran, but the session is still in the foreground.**
`/bg`, the alias of `/background`, normally moves the conversation into a background session, continuing any response under way. It doesn't do so while a `/ship` or `/steward` watch is on. Read the reason it prints.

**Exiting shows `Background work is running`.**
Some kinds of background work, such as subagents or workflows, stop when you exit, and this dialog is the warning. Pick `Move to background and exit` to background the session as `/background` would and land back in your shell.

**The dialog has no `Move to background and exit` choice.**
Agent view is turned off, and the option is hidden in that case.

**`/fork` started a subagent.**
The cause is the same. `/fork` ordinarily copies the conversation into a new background session, but with agent view turned off it launches a forked subagent.

**The new row is named `my-session (2)`.**
Another background session already had the conversation's name. Claude Code numbered the newcomer and left the older row as it was. Select the new row and press `Ctrl+R` to rename it.

**The forked copy isn't doing anything.**
You ran `/fork` with no prompt, so the copy is waiting for its first instruction, and its selected row reads `space to send it a prompt`. Select the row and press `Space`, or run `claude attach <id>`. To have a copy start at once, include the task:

```text
/fork open a draft pull request with the work so far
```